**Q:** We already pay for Datadog. Doesn't a profiler like that tell us why our code is inefficient?

**A:** Not according to Anthropic's article "Optimize code performance quickly" (October 6, 2025). It describes Chrome DevTools, New Relic, and Datadog as traditional profiling tools that let developers examine flame graphs and CPU hotspots, the places in the code that consume the most processor time. In Anthropic's account, these tools show where time is spent without explaining why the code there is inefficient. The article adds that profiling can leave you with data pointing to slow functions but no clear optimization path, and that production profiling needs careful sampling so that it doesn't hurt performance further.